**If I launch several Claude Managed Agents sessions on the same task at once, does each one build its prompt cache from scratch?**

Not necessarily: sessions running side by side can read each other's cache entries. This happened in Anthropic's test of Claude Haiku 5.5 on October 7, 2026, where each of 79 tasks had five attempts running in parallel.

The sharing is visible in the caching factor, which is the token cost with every input token at the uncached input price divided by the cost with caching. With each session priced by itself, the factor was 1.7. On the token counts as actually recorded, which include reads of entries that sibling attempts had written, it was 1.9.